**How do I give Claude Cowork my close files so it can write the variance commentary?**

Use a working folder. Drag the files you'll need into one folder on your machine: the actuals, the prior period, the budget and the chart of accounts. Then point Claude Cowork at that folder, which appears in Cowork's chat bar. A March close folder named `FY26-Close / March` might hold:

```
actuals-mar-2026.xlsx
actuals-feb-2026.xlsx
budget-FY26.xlsx
chart-of-accounts.pdf
```

The folder works in both directions. Cowork reads its inputs from it and writes the variance narrative back to the same place.